The tres-rollup-review skill (TRES Finance plugin for Claude Code) has a fallback for organizations whose MCP schema lacks `subTransactionRollupRulePreview`, an absence confirmed with `validate_query` or `introspect`. Claude runs one fully filtered count query, applying every filter of the rollup rule and selecting only `totalCount`:

```graphql
subTransaction(... excludeRollups: true ...) { totalCount }
```

The result is slightly less precise than the engine preview, since it does not exclude the incomplete period or the buffer tail. Claude is told to say so when reporting the number and to keep the `~` prefix on it.